**Getting the numbers right for a newsletter**

A school librarian edits the monthly staff newsletter and is drafting a short item on AI Fluency for K-12 Educators, a Claude Academy course. She wants one line that shows readers the size and purpose of the organization that partnered with Anthropic on it, and she doesn't want to guess at a figure.

The partner is Teach For America, which has a network of over 72,000 alumni. It works to ensure every child has the foundation to learn, lead, and thrive.

She should word the figure carefully. The count is "over 72,000", and it refers to Teach For America's alumni network. A correct line would read: "The course was developed by Anthropic in partnership with Teach For America, an organization with over 72,000 alumni."